**I attached a couple of folders to the imported copy of my project before deciding to merge it. Will they follow?**

That depends on where the folders are. When you choose **Merge into existing** for a duplicate imported project in Claude Desktop on third-party (3P), folders that you attached to the duplicate move to the existing project along with its chats and sessions, on one condition: they must be outside the **Projects** folder of your Claude files folder. Check each attached folder's location before merging, because this rule covers only folders outside **Projects**. A duplicate here means an imported project that has the same name as one already in Claude Desktop.